**A colleague asked me "where does my code go when I use Claude Code?" and I guessed it passes through some intermediary service. Was I right? And does it get used for training?**

No intermediary is involved. Claude Code runs on your own machine and talks directly to Anthropic's API, with no third-party servers in between. The context that Claude needs is sent to that API for inference.

On training, the commitment comes with a plan condition: under the Enterprise plan, Anthropic does not use your code or your prompts to train its models. When you pass the answer along to your colleague, keep the Enterprise plan in the sentence, because that is the plan the statement applies to.